**Q: Our team writes Claude Tag channel instructions in Japanese, and I was told we get less room than English teams because the cap counts bytes. Has that been fixed?**

It has. The Claude Code 2.1.290 release, dated October 5, 2026, changed the Claude Tag channel instructions limit to 8,192 characters, measured in characters instead of bytes. The stated purpose was to give non-English text the same room. That release also added a character count beside the Save button on the Configure page, so you can watch how close your instructions are to 8,192 before saving.